A senior estimator has ten minutes before a review and wants three things at a glance: every limit taken from the print, whatever could not be made out, and the decisions waiting on him.

The geometry estimate contract of the claude-for-manufacturing plugin (anthropics/claude-plugins-official) requires a list for each. `tolerances` holds every tolerance read, with `characteristic`, `value`, `reading_basis`, `source_ref` and `key_characteristic`, which is the drawing's KC label or null.

`unreadables` records what could not be read, where, and why it matters. It may be empty, and an empty list means everything was read. `questions_for_estimator` is a list of strings that may also be empty. It collects inferred datums, assumptions in the operation list, and anything else the estimator must rule on at Gate 3, the point where he confirms or declines the estimate.